**Telling the estimator how each line's geometry was obtained**

An estimator reviewing a line imported from a STEP file with no drawing is told that the import is unverified and that each feature is a reading to confirm (path C1). For a line built from written specs, the notice is that all dimensions are `from_text` and the result is only a rough order of magnitude, or ROM (path A). A line adapted from another part's model (path B) lists that model, its unchanged version and each parameter *from → to* with view and zone, or explains why it fell back to C2. These are Gate 3 disclosures in `rfq-to-quote`, a Claude for Manufacturing skill.